**Worked example: inviting a colleague from a sister organization to a Claude artifact**

Priya's company is on Claude Enterprise and runs two organizations under one parent organization. In hers, **Email invitations outside your organization** is off, but an Owner has turned on **Email invitations within your parent organization** (beta). She wants comments on a doc from Tomas, who works in the other organization.

**Priya's side.** She opens the doc, clicks "Share," and types in the **Add people** field. Tomas isn't suggested, so she enters his full work address, which is at a domain the company has verified. The Invite option reads "Within your parent organization." She selects it, chooses "Commenter" under **Their access**, and clicks "Invite." Any address outside a verified domain would have been refused with: "Your organization only allows inviting people with an email address at your company. Check the address, or ask your admin." Had Tomas been in Priya's own organization, he would have been added directly with no invitation.

**Tomas's side.** He must be signed in with the invited address and to an organization under the same parent. He also has a personal account, so he switches first. Skipping that step would show "This invitation isn't available" or "Page not found." Commenting, editing, or opening a doc or sheet requires Artifacts to be turned on in his own organization.

**What Priya keeps in mind.** In every other way Tomas counts as someone invited from outside her organization, and he takes one of the 50 places allowed per artifact. At any access level he can duplicate most artifacts into his own organization, and removing his access later doesn't remove that copy.